`DOC_TEST_MODE`, an environment variable meant for an automated test harness, decides which directory bash commands use in Anthropic's Python orchestration mode example for the Claude API (`claude-opus-5-6`). When it is set, bash gets a small throwaway fixture directory that is removed on exit. Developers leave it unset, and commands then run wherever the example was launched, so targeting a project means starting the program there. Commands are unsandboxed and run with the launching process's permissions.

```python
if DOC_TEST_MODE:
    WORK_DIR = tempfile.mkdtemp(prefix="orchestration-")
    atexit.register(shutil.rmtree, WORK_DIR, ignore_errors=True)
else:
    WORK_DIR = os.getcwd()
```